**Q: I've gone through the campaign and contact tools in the Brevo plugin. Is there anything for the account itself, or for who the emails come from?**

Two account-level tools appear in the Brevo plugin for Claude, and they open the tool list on its Claude marketplace page: `accounts_get_account` and `senders_get_senders`. The first is named for the account and the second for senders. Both are "get" tools, and the list has no "create" tool for accounts or senders. The other 19 of the plugin's 21 tools deal with contacts, attributes, lists, segments, email campaigns, A/B test analytics, SMS campaigns and templates.